**`browserFallback` in `inferenceGatewayOidc`**

`browserFallback` is a boolean in the Claude Desktop on 3P `inferenceGatewayOidc` object (deprecated, still working). With the `broker` sign-in flow, which uses the OS Microsoft Entra broker, it lets sign-in continue in the system browser if the broker is missing or reports a fault. Register the redirect URIs of both flows and leave `resource` unset. After a fallback, the app stores any refresh token the identity provider returns. A Conditional Access policy that checks the device can refuse the browser sign-in.

```json
"browserFallback": true
```